`file_`, `sesn_` and `sesrsc_` begin the three kinds of ID that appear in file handling for Claude Managed Agents (beta). A file ID like `file_abc123` fills a resource's `file_id` and identifies a file to download. A session ID like `sesn_abc123` is the value for the `scope_id` filter when listing files, a filter that needs the `managed-agents-2026-04-01` beta header. A resource ID like `sesrsc_01ABC...` is what you supply to remove a file from a session, as in Python:

```python
client.beta.sessions.resources.delete(resource.id, session_id=session.id)
```